**Claude Tag error: "The issuer URL must be an https URL on the same host as the token endpoint"**

The message "The issuer URL must be an https URL on the same host as the token endpoint. Leave it empty to use the token endpoint as the audience." appears while an admin connects an OAuth 2.0 authorization server on Claude Tag's **Federated agent access** page. It reports that the **Issuer URL** value isn't an HTTPS URL on the token endpoint's host. There are two fixes: enter the issuer identifier that the server uses on that host, or clear the field.